Five business days is the time within which a Model Context Protocol (MCP) group should get an initial response after taking a disagreement to the Core Maintainer group. What the Core Maintainers receive is a written record of the decision at stake, the options that were weighed and where people disagree, together with a clear ask. Preparing and presenting that material is the Lead's part of the escalation procedure in SEP-2149, the Final process proposal on group governance created 2025-01-15.